Adapting templates to a team's way of working, changing plugin behavior and setting up MCP servers are tasks that one Claude marketplace listing assigns to a single plugin. In the listing's own words, it lets you "Configure MCP servers, adjust plugin behavior, and adapt templates to match how your team works." That plugin is Plugin Management.